# Troubleshooting: a Claude Code self-hosted runner exits at start behind the Agent Proxy

A runner that has the self-hosted Agent Proxy's address normally registers through the proxy. The error text shows where to look when it exits instead.

## `(HTTP 407)` in an error that names the Agent Proxy

Update every copy of the proxy. Confirm that the secret the runner starts with is current, and that the Agent Proxy key is for the same environment. Contact your Anthropic account team if the failure continues. The error suggests opting out, but read up on direct registration first, since it requires opening direct access to the Anthropic API.

## The proxy `refused the connection (HTTP 403)`

A device in front of the proxy may have refused the runner, so check that first. If none did, contact your Anthropic account team, because your organization's compliance settings may not allow the proxy.

## The proxy `refused the connection (HTTP 503)`

Work through the causes of the `proxy unavailable` error, which appears on requests through the Agent Proxy.

## `RegisterRunner failed: getaddrinfo EAI_AGAIN api.anthropic.com`

On a runner under the egress rule, the rule that restricts runners' outbound traffic, this message means that the runner is registering directly rather than through the proxy. Check in this order:

1. The runner gets the proxy's address.
2. No older `claude` is in use, including one that a wrapper script starts.
3. Every copy of the proxy is updated, and then the runner's Claude Code.
4. No setting makes the runner register directly.

Leave DNS closed and `HTTPS_PROXY` unset throughout.